# Choosing between the org-plugins directory and a marketplace in Claude Desktop on 3P

Administrators of Claude Desktop on 3P (third-party deployments) can hand plugins to users through a plugin marketplace or through the organization plugins directory. The directory, named `org-plugins/`, is a system-wide folder on each device, and Claude Desktop loads the plugins that it finds there. For most deployments the marketplace is the recommended route. These questions show when the directory fits.

**Can your devices reach a git server or an HTTPS file host?** If they can't, use the directory, which exists for that situation. If they can, start with a marketplace.

**Does the plugin need to work in Code sessions?** Then distribute it through a marketplace. A plugin copied into `org-plugins/` is available in the Claude tab, but Code sessions leave its skills, commands, sub-agents, and hooks unloaded.

**Can you place files at a fixed system path on every platform you support?** The location depends on the operating system:

| Platform | Directory |
| - | - |
| macOS | `/Library/Application Support/Claude/org-plugins/` |
| Windows | `C:\Program Files\Claude\org-plugins\` |
| Linux, Claude Desktop 18.35363.0 or later | `/etc/claude-desktop/org-plugins/` |

A Linux fleet needs Claude Desktop 18.35363.0 or later to use that path.

**Do you need permissions on the plugin's tools?** A directory plugin declares its MCP (Model Context Protocol) servers in a file called `.mcp.json`, and that file has no way to set a `toolPolicy`. Plan to define tool permissions for those servers in your managed configuration, separately from the plugin folder that you copy to devices.